**The Claude Cookbook's interactive notebooks**

The Claude Cookbook provides interactive Jupyter notebooks that demonstrate functionality such as PDF handling and embeddings. This description of the Cookbook appeared in the evaluation recorded in its own retrieval augmented generation (RAG) guide, published July 2, 2024, where both the reference answer and the generated answer pointed to those two topics as examples of what the notebooks cover.